A social-media scheduling app needs to send a handle as message text through `ant`, the Claude API's command-line tool. The value begins with an at sign, which `ant` uses to mark a file reference, a path whose contents get inlined. The developer has been changing the shell quotes around the flag with no luck.

Shell quotes are not what decides it. In a stdin document or a structured flag value such as that of `--message`, a leading `@` must be escaped to travel as text, and the escape follows the quoting inside the YAML or JSON itself.

In YAML or JSON with double quotes, he writes two backslashes:

```text
"\\@username"
```

In YAML with single quotes or none, one backslash is correct:

```text
\@username
```

He checks how the value is quoted within the document and picks the matching form.